Dynasty described its relationship with Anthropic and with advisors through a flight metaphor, in a quote published in the Claude for Financial Advisors announcement: "Anthropic is the engine, Dynasty is the plane, and the advisor is always the pilot." Dynasty said it builds the plane so advisors can fly it at scale and safely, without touching the machinery underneath. The result, in its telling, is that advisors get their time back rather than another dashboard.